An Enterprise Admin Console sign-in in Claude Code gets replaced if the user logs in to a different account with `/login`. For that reason, `/status` should come first and `/login` second when Claude Code reports certain credential problems. The messages that call for this order are `no usable credential — see detail`, `Run /status for details · API Error`, and `Not logged in · Run /status for details`.